The review-reputation skill in Anthropic's Small Business plugin includes a sample of how not to answer a negative review. It reads: "We're sorry you feel this way. Our records show the technician arrived within the scheduled window and our policy clearly states that parts orders can take 5-7 business days. We pride ourselves on customer service and hope you'll give us another chance." The skill marks this reply as bad because it is defensive, cites policy at someone who is upset, and reads as a rebuttal to every future customer who finds it.